# Incident review: the edit that succeeded and then vanished

**Setup.** Two Claude Managed Agents (beta) sessions, A and B, ran on a self-hosted environment, each in its own sandbox. Both attached the same memory store with `access: "read_write"`. In this arrangement a worker keeps a local copy of the store under `/mnt/memory/` and syncs after a tool call once the sync interval (15 seconds by default) has passed.

**Symptom.** Session B's agent used `edit` to add a line to `release-steps.md`. The call returned success. Later the line was missing from both the file and the store, and the agent had carried on without comment.

**Timeline.**

1. Both workers synced, so both sandboxes held the same version.
2. Session A changed `release-steps.md`, and its worker uploaded the file.
3. Session B edited its own, now outdated, copy. The `edit` tool touches only the local file.
4. Session B's worker reached its next sync.

**Cause.** At step 4 the memory had changed in the store and in B's sandbox since B's previous sync. That is the definition of a conflict, and a deletion on either side would have counted as a change too. For a read-write store, the worker settles conflicts at the next sync. When both sides were modified, the store's version overwrites the local file, so B's line was discarded.

**Why nobody noticed.** The agent receives no notice of such a loss, and the successful tool result is not revised. The single trace was a warning in the log of B's worker.

**Follow-up.** The team now reviews worker log warnings. It also lowered `memory_sync_interval` on its Python `EnvironmentWorker` to `10` seconds, which narrows the window for stale memories at the cost of more memory store requests.